**Where did `demo-memory` come from?**

A directory called `/mnt/memory/demo-memory/` in a Claude Managed Agents sandbox belongs to a memory store (beta, persistent text documents) displayed as "Demo Memory". Sanitizing made the letters lowercase and swapped the space for a hyphen; any longer stretch of non-alphanumeric characters would likewise become just one hyphen. Applications should look the path up instead of computing it. It is reported on the session's memory-store resource as `mount_path` (`mountPath` for Java and PHP, `MountPath` for C# and Go). Amazon Bedrock doesn't mount stores as directories.